Registering a new notebook in the Claude Cookbooks means giving it an entry in the repository's `registry.yaml` file. The anthropics/claude-cookbooks repository includes a slash command for that job. It directs Claude to create the entry for whichever notebook the prompt names. The command's stated description is "Add a new notebook to registry.yaml", and it is stored at `.claude/commands/add-registry.md`.